A newsroom's research tool marks a job as failed and disconnects the moment anything labelled an error comes from the agent session. Editors see red banners, and the C# developer has no record of how those sessions actually ended.

In Claude Managed Agents (beta), a `BetaManagedAgentsSessionErrorEvent` on the event stream is something to log while you keep reading. If the session gives up, an idle or terminated event follows, and those are the events that decide when the loop stops. The error's type is available through `error.Error.Type.Raw()`.

```csharp
await foreach (var e in stream.Enumerate())
{
    switch (e.Value)
    {
        case BetaManagedAgentsSessionErrorEvent error:
            Console.Error.WriteLine($"Session error: {error.Error.Type.Raw()}");
            break; // leaves the switch; the loop keeps reading
    }
}
```

`stream` is opened with `client.Beta.Sessions.Events.WithRawResponse.StreamStreaming(session.ID)`. Add cases that exit on `BetaManagedAgentsSessionStatusTerminatedEvent`, or on `BetaManagedAgentsSessionStatusIdleEvent` when its stop reason is not `BetaManagedAgentsSessionRequiresAction`.